**Just allowed a new domain on my Claude Code cloud environment. Restart the session, or wait?**

Wait about a minute first. When you change the network access of an Anthropic-hosted cloud environment, existing sessions follow the new setting within about a minute for requests that commands such as `curl` send through the agent proxy. Retry the request after that time has passed. If it's still blocked, start a new session.

That timing covers only traffic that goes through the agent proxy. Requests to some package registries, such as npm and PyPI, and to some content delivery networks (CDNs) skip the proxy, so existing sessions might still reach such a host after you remove access to it.